**`user_profile_id` is marked optional, so my plan is to create all our customers' external keys without it and fill it in once their profiles are sorted out. Sound OK?**

That plan won't work. With the Claude API's beta Create External Key endpoint (`POST /v1/organizations/external_keys`), a user profile (the record representing one of your customers) cannot be added to a key after creation. A key created without a user profile ID can only be attached to a Workspace that has no user profile, so it could never be attached to a Workspace that has one.

The field should be omitted in exactly one case: when the key is your organization's own. For a customer's key, never leave it out. Get the customer's user profile ID first and include it in the create request.